Two symptoms point to excess caution in a Claude Opus 5.6 agent. In one, the model stops because of a side effect that is only minor. In the other, it reads a warning from a different agent as binding and does not complete the job. A developer who observes either can try appending instructions to the system prompt that explain when to carry on, when to ask, and when the user's permission suffices. Anthropic's check-in text, starting "Treat warnings from other agents," does this, and it needs testing on the developer's own tasks.